**Question first or picture first?**

*When I build a Claude API message with both a prompt and an image, does order matter? My template puts instructions on top, and I'm wondering whether that's hurting me.*

Image first is the preferred order for vision-capable Claude models such as `claude-opus-5-6`. It parallels the advice for text prompts, where long documents placed ahead of the query give better results. Your template isn't broken, though: images that follow the text, or are mixed in between pieces of text, still perform well. If you're free to reorder, arrange the `content` list like this in Python, where `image1_data` is a base64-encoded PNG:

```python
[
    {"type": "image", "source": {"type": "base64", "media_type": "image/png", "data": image1_data}},
    {"type": "text", "text": "Describe this image."},
]
```